Fresher memories across sessions cost extra memory store requests on a self-hosted Claude Managed Agents worker (beta). The trade-off is controlled by the minimum gap between syncs, which starts at 15 seconds and can go down to 5 seconds but no lower. Each SDK writes the value differently: a ten-second gap is `10` in Python, `10_000` in TypeScript, and `10 * time.Second` in Go. On `EnvironmentWorker`, the option is `memory_sync_interval` (TypeScript `memorySyncIntervalMs`, Go `MemorySyncInterval`).